Data engineers at a ski-resort operator already execute their snow-report agent's commands on company servers. They would now like the records of the agents and their past runs to sit on those servers as well, beside the rest of their operational data.

Their current setup is a self-hosted sandbox, which moves tool execution to their machines while Anthropic operates the service. The larger step is self-hosted Claude Managed Agents. With it, you run the whole Managed Agents service, not only the sandboxes, and you store agents, sessions, and session history on your own infrastructure. To request access, the team contacts its Anthropic account team.

Local storage doesn't stop data from being sent. By default, each model request still sends the conversation history and tool results to Anthropic. Claude Managed Agents is a beta feature.